Years of mergers have left a food conglomerate's patents recorded under several spellings of the parent company's name, and a few under a subsidiary that was dissolved. A corporate paralegal has been asked to find the mess before a financing round.

The ownership hygiene check in `/ip-legal:portfolio --audit`, from the ip-legal plugin in Anthropic's claude-for-legal repository, covers both problems. It flags assets whose `owner` field is not a currently active entity according to the entity register, if one is available, because those assets may need recordal of an assignment. It also surfaces owner name inconsistencies, where the same entity appears under different name strings across assets, so they can be cleaned up. In the audit output, these fall under OWNERSHIP as "Assets with unrecognised owner strings" and "Owner name inconsistencies".